**Q: I came across a skill called matter-workspace in Anthropic's claude-for-legal repo on GitHub. What is it for, and who needs it?**

It belongs to the privacy-legal plugin, the Privacy Counsel Plugin in that repository, and it manages matter workspaces. A matter workspace keeps the context of one client or engagement separate from every other. The intended users are multi-client practitioners in private practice, whether solo, at a small firm or at a large firm, because they work across many matters and context from one must not leak into another. The skill describes itself as "the thin file-management layer that makes that true." In practice, it lets such a practitioner create, list, switch and close workspaces, or detach from all of them.